**An editor plugin that writes whatever code is asked for**

Two engineers ship an editor plugin built on Claude. A user types "add pagination to this list" or "write a script to rename these files," and the plugin replies with code and an explanation of it. The engineers need to know which category their product falls into.

Claude Platform sorts offerings into two classes, promptable and non-promptable, according to what end customers can do. A coding assistant is a typical promptable offering. Its end customers can describe any feature, fix, or script, and they get back code and explanations. The plugin matches that description on both sides: users choose the task freely, and they receive the code and explanation that result. The engineers should classify it as promptable and look up the requirements that apply to promptable offerings.